**Who handles conflicts and retention when using ip-legal**

Conflicts checking stays with the practitioner or firm when they use the ip-legal plugin from Anthropic's claude-for-legal repository; a new matter's intake records the user's declarations and nothing more. Retention policy likewise falls outside the tool, since a closed matter is moved to an archive and never deleted. Both tasks appear among the things explicitly not done by the skill that creates, switches and closes client matters, the matter-workspace skill.